Before training two new assistants, bookkeeper Helen wants a checklist of every billing task they could hand to Claude for a client who uses GoHighLevel. She needs the complete list, not a rough idea.

MakeBox's Invoices & Payments for GoHighLevel plugin, from the Claude plugin marketplace, includes eight skills, each aimed at one kind of request:

- check-unpaid-invoices shows who owes money and how late it is.
- send-invoice prepares and sends one invoice.
- remind-about-invoices writes and sends reminders for late invoices.
- record-payment notes a payment made outside the invoice.
- review-payments shows the money that came in over a period.
- set-recurring-invoices sets up, lists and stops recurring invoices.
- void-invoice voids a wrong, double or unneeded invoice.
- more-gohighlevel-tools reads or changes other parts of GoHighLevel.

Helen's checklist has seven invoice and payment tasks plus one skill for everything else.